Maintenance and access control were the two problems with the AI bots that Carvana built for Slack before adopting Claude Tag. Upkeep fell to a small team that babysat the bots alongside its real work. Access was the bigger challenge, since linking the bots to more services while keeping each team's permissions intact would have taken significant extra effort. The two tools showed what was possible but consumed time and resources better spent running the business, according to Carvana's SVP of Engineering and Analytics, Alex Devkar.